**Lost runners in Claude Code self-hosted environments**

A lost runner in a Claude Code self-hosted environment can lead to a command running twice. Self-hosted environments, in public beta on Team and Enterprise plans, run cloud sessions on runners that you deploy inside your own network. If a runner is lost while a command is in progress, the session can resume on another runner. There, Claude sees the interrupted tool call paired with a result saying that its outcome is unknown, and the command can be run again.